Before retiring its API key, the team behind a sports-highlights caption writer has two worries. Match days bring bursts of requests, and the finance lead tracks Claude API usage by workspace. The developer asks whether short-lived sign-ins from the cloud provider would fall under different limits or be counted somewhere else.

Neither changes. A federated token from Workload Identity Federation, meaning the short-lived Anthropic access token returned in exchange for a signed JWT from the team's identity provider, is scoped to one workspace. It follows that workspace's rate limits and usage attribution, the same as an API key does.

The practical step is to land the token in the intended workspace: enable the federation rule for that workspace, or set `workspace_id` in the exchange request when the rule covers several. Moving to federation is not a way to escape the workspace's rate limits on busy days.